When an agent loop exits, three jobs remain: record finished tool results that Claude hasn't received, halt work still in progress, and mark each unfinished call as `failed` in `messages`. They matter on abnormal exits too, such as a request failure or an error raised while waiting for a tool. Anthropic's example Python async tool loop for the Claude Messages API puts all three in a `finally` block, so they run in those cases as well.